**Reference sheet: abbreviations in the clinical trial protocol template**

Part 10.3 of FDA-Clinical-Protocol-Template.md, from the clinical-trial-protocol skill in Anthropic's anthropics/healthcare repository, lists the abbreviations that the template uses. The list is a starting point. According to the template, it "should be customized for each protocol," which means dropping unused entries and adding new abbreviations that the protocol introduces. A selection of the entries follows, grouped here by theme.

**Events and problems**
- AE: Adverse Event
- SAE: Serious Adverse Event
- DRE: Disease-Related Event
- UP: Unanticipated Problem

**Safety monitoring and oversight**
- DSMB: Data Safety Monitoring Board
- SMC: Safety Monitoring Committee
- ISM: Independent Safety Monitor
- IRB: Institutional Review Board
- EC: Ethics Committee
- OHRP: Office for Human Research Protections

**Study operations and data**
- CRF: Case Report Form
- eCRF: Electronic Case Report Forms
- CMP: Clinical Monitoring Plan
- DCC: Data Coordinating Center
- MOP: Manual of Procedures
- SOA: Schedule of Activities

**Analysis and terminology**
- SAP: Statistical Analysis Plan
- ITT: Intention-To-Treat
- ANCOVA: Analysis of Covariance
- LSMEANS: Least-squares Means
- MedDRA: Medical Dictionary for Regulatory Activities
- SOC: System Organ Class

Several entries look alike. SAE is an event while SAP is a plan. SOA is a schedule, SOC is a System Organ Class, and SOP, also on the list, is a Standard Operating Procedure. Under the customization rule, a protocol that never uses ANCOVA or LSMEANS would delete those two lines.